Noor, a senior engineer, reviews a junior colleague's pull request and leaves two comments. The first says, "Rename this variable to `retry_count`." The second says, "This whole module should be event-driven." An agent answers both, but only the rename shows up as a commit. Noor asks whether the second comment was missed.

It wasn't. The repository uses PR Steward, a Claude agent for open GitHub pull requests, in public beta on Team and Enterprise plans. When a person leaves a review comment, PR Steward attempts small, specific changes and replies to the comment. When the request is large or about the design, it can reply without pushing anything.

The rename is small and specific, so PR Steward attempted it. The redesign is a design request, and a reply alone is expected behavior. Noor and her colleague can take up that larger change themselves.